Halfway through building an in-chat map of hiking trails, Ingrid finds that her panel cannot fetch trail outlines from an outside web address. The data is easy for her own server to get.

Her panel is an MCP app widget, an interactive page that the chat host renders in a sandboxed iframe. According to the `build-mcp-app` skill in anthropics/claude-plugins-official, widgets cannot make network calls to arbitrary origins because they are restricted by CSP (content security policy). The skill says to route such calls through `callServerTool`. The method `app.callServerTool({name, arguments})`, on the `App` class from `@modelcontextprotocol/ext-apps`, runs from widget to server and calls another tool on the same MCP server. Ingrid registers a tool that fetches the outlines, then has the widget call it by passing that tool's `name` and its `arguments`.